**I can already see a memory store listed in `outputs` while my Claude Managed Agents dream is `running`. Does that mean the result is ready to grab?**

Not yet. A dream (research preview) rebuilds a memory store asynchronously, and the output store's ID shows up shortly after the run starts. The `memory_store` entry references a fully populated store when `status` reaches `completed`, so wait for that before using it.

At that point, pick out the entry by its type. In the Python SDK:

```python
output_store_id = next(
    output.memory_store_id for output in dream.outputs if output.type == "memory_store"
)
```

C# and Go developers will find the same array under the name `Outputs`.